Formulas can disappear from an Excel workbook for good when it is opened in a particular openpyxl mode and then saved: values take their place, and the loss is permanent. The mode in question is meant for reading calculated values, and it is switched on like this:

```python
load_workbook('file.xlsx', data_only=True)
```

This warning about saving after a `data_only=True` load appears among the openpyxl best practices of the xlsx skill, in the excel-demo of the anthropics/claude-agent-sdk-demos repository.